YMCA South Australia named three near-term priorities for its use of Claude in Anthropic's case study of the nonprofit. The first was broader adoption through phased change management. The second was expanding custom skills for structured site autonomy, which means skills that let center managers develop new program concepts into well-structured proposals without corporate services involvement at the ideation stage. The third was packaging AI tools so that any staff member can access them.